**Is unlinking a harmless reset?**

*I've always treated disconnect-and-reconnect as a safe fix for OAuth trouble. Same for `This user profile already has an active connection` in Claude linked billing?*

No, unlinking has a cost here: it stops billing that profile's customer. In Claude Platform OAuth linked billing (beta), `user_profile_already_linked` with that description means the user profile you sent is tied to another Claude organization. That existing connection could be perfectly correct. The person might simply be signed in to an account that can't approve for the linked organization. Before you unlink anything, ask the customer whether they want to move to another organization, and leave the connection alone until you have their answer.